**Why a tool decision can arrive with no classifier verdict**

Some tool calls in Claude Code telemetry carry no record of what the auto mode classifier concluded, even on v2.1.301 or later. That happens when a permission rule, allow or deny, settled the call, or when auto mode approved it without consulting the classifier. It also happens when the user responded to the prompt shown after repeated blocks, and when a Code Mode call was already covered by the classifier's review of the code. In each situation, the `claude_code.tool_decision` OpenTelemetry event omits `classifier_verdict`.